**Q: `API_TIMEOUT_MS` in Claude Code defaults to ten minutes, so any streaming answer that runs longer gets cut off, correct?**

That's a misreading of what it measures. `API_TIMEOUT_MS`, default 600000, is the time in milliseconds that each request attempt has to receive its response headers. After the headers arrive, it places no limit on how long a streaming response runs, so this variable won't end a long streamed answer. The reason to raise it is a slow network or a proxy. For example, this gives each attempt 15 minutes:

```bash
export API_TIMEOUT_MS=900000
```

The value also caps the first-byte deadline, the time Claude Code allows for the first response byte of a streaming request.